**Which Files and Skills response shape a request receives**

Raw HTTP requests to the Files or Skills API kept getting the older beta response shapes as long as they carried the `files-api-2025-04-14` or `skills-2025-10-02` header. Code written with the Anthropic TypeScript SDK behaved differently after the 0.122.0 release on 2026-08-27, which dropped both header pins from the beta namespaces. Results then matched what `client.files` and `client.skills` return, and their types carried a `Beta` prefix. The two namespaces that changed were `client.beta.files` and `client.beta.skills`.